Priya, a freelance translator, has signed in to Claude on a home laptop, a tablet, and a borrowed desktop at a co-working space over the past months. She has lost track of where she is still logged in and wonders whether there is any overview.

Claude's session management gives her one. It shows every device and browser where her Claude account is currently logged in, and it lets her act on each entry. She finds it under Settings > Account, in the Active sessions section ("Where you're logged in" in the updated Settings layout). From that list she can log out the co-working desktop she no longer uses, or directly terminate any session she doesn't recognize. This keeps her in control of her account's security. A remote logout removes a device from the Claude account but leaves Claude Code on that device logged in.